`client.Messages.*` is the non-beta message path of the Claude C# SDK, as opposed to `client.Beta.Messages.*`. Among the features that it covers are vision, citations, search results, mid-conversation system messages, and request and response headers. Each of these is non-beta, so the matching `MessageCreateParams` is the one defined in the `Anthropic.Models.Messages` namespace.